**Q: How accurate are the file count and size that Blast Radius shows for `rm -rf`?**

The count is approximate. Blast Radius, the Claude Code mod that previews what a risky shell command would change, takes its counts from `find`. A path matched twice is counted twice, and a file name containing a line break is not counted.

Sizes come from `du -k`, so a size is the space on disk, to the nearest kilobyte. The list in the `rm` report shows only the first 10 files, so it won't name everything in a larger deletion. Measuring a very large tree can take a few seconds.